Inappropriate content from a customer service bot is sometimes the deliberate goal of the person typing, who is exploiting a vulnerability in the model to obtain it. A developer building on Claude can work to prevent this by using methods such as input validation and harmlessness screens. Anthropic groups those methods under jailbreak mitigation, an additional step for strengthening the guardrails of a deployed support chatbot.